**Q: How long should I wait after `storage_not_ready`? It showed up on Messages API calls right after one of our workspaces got its bucket. We offer Enterprise Frontier Safeguards to customers on Claude Platform.**

About a minute. `storage_not_ready` is a 503 error that Messages API requests can return after a workspace gets a bucket, and the fix for a platform offering Enterprise Frontier Safeguards (EFS) is to send the request again in a minute. There is also a step to complete before you route real customer traffic to that workspace: verify the setup. The order is to wait a minute, try again, verify the setup, and only then send real traffic.